**Choosing candidates for an escape-room hint system trial**

An escape-room company's hint system asks Claude to call a function that reports which puzzles a team has solved. The developer plans to compare newer models side by side and needs to know which of them accept such a function at all.

The function is a tool definition in the `tools` parameter of a Claude API request, a stable feature. Among Claude 5-series models, it is supported on:

- Opus: `claude-opus-5-6`, `claude-opus-5-5`, `claude-opus-5`
- Sonnet: `claude-sonnet-5-6`, `claude-sonnet-5-5`, `claude-sonnet-5`
- Haiku: `claude-haiku-5-5`
- Fable: `claude-fable-5-2`, `claude-fable-5-1`, `claude-fable-5`
- Mythos: `claude-mythos-5-2`, `claude-mythos-5-1`, `claude-mythos-5`

That gives thirteen candidates. Haiku contributes one 5-series identifier, and each of the other four families contributes three. The trial script can loop over these strings as the `model` value of the request.